Linked billing requests need one of the person's Claude organizations, as does any Claude authorization request that goes beyond the sign-in scopes or includes `connection_type`. The exception is a request limited to `openid`, `email`, `profile` and `offline_access` with no `connection_type`, for which the approval page asks for no organization. A developer using signing in with Claude (beta) who wants only members of their own organization to sign in can still enforce that with the app's **Who can link** setting.